Saying hello to Claude Opus 5.6 through the Messages API takes three values: the model ID, a token limit and one message. From a shell, the `ant` CLI accepts them as flags:

```bash
ant messages create \
  --model claude-opus-5-6 \
  --max-tokens 1024 \
  --message '{"role": "user", "content": "Hello, Claude"}'
```

In Python, after `import anthropic`, the same values become the keyword arguments `model`, `max_tokens` and `messages`, with the message wrapped in a list. The method that receives them is `anthropic.Anthropic().messages.create`.